The prefix `slws_` marks a workspace's identifier in `anthropic_beta_claude_tag_slack_workspace`, the beta Anthropic Terraform provider's resource for a connected Slack workspace. Inside the `sources.reply_mode` group of that resource, the value is held in a String attribute that is read-only. The attribute is named `slack_workspace_id`, and it is nested under `sources.reply_mode.slack_workspace`.